**Still on 0.15.0 with Docker Compose, and my notes say to stop `cma-server` before resetting the worker token signing key. Is that the right service name? Self-hosted Claude Managed Agents.**

On 0.15.0 or earlier the service is called `cma-onprem`; later releases use `cma-server`. During the upgrade, right after the database backup, stay in the old Compose directory and run:

```bash
docker compose stop cma-onprem
echo "DELETE FROM store_config WHERE key = 'worker_token_key';" \
 | docker compose exec -T postgres sh -c 'psql -U "$POSTGRES_USER" -d "$POSTGRES_DB"'
```

The new release creates a fresh key at startup. Had you already upgraded, you would stop running work first, do both steps from the running stack's directory (with `docker compose stop cma-server`), and then start the new release again.